**Suspected intrusion as a compromise trigger**

Suspected intrusion is one of the cases that start the compromise response for a Claude Enterprise MCP tunnel. It covers two places: an Owner's account or session, and any cluster or host that runs the tunnel stack. Suspicion alone qualifies. When the suspect place is a cluster or host, the response isn't limited to one tunnel but is carried out for each tunnel that has an install on that cluster or host.